**Who sends the tool results back to Claude?**

*First week with the Claude API. I defined a `get_weather` tool, Claude replied asking to use it, and then nothing happened. Do I have to run the function and call the API again every single time?*

Something has to do that, and the SDK can do it for you. The cycle you ran into is called the agentic loop, and the tool runner, a beta helper in the Claude SDKs, automates it. The runner calls the API, spots any tool use requests in the reply, executes your tool functions, and sends their results back to Claude. It repeats those steps until Claude stops calling tools. You write the function behind `get_weather`, and the runner handles the round trips.